**Troubleshooting: shared Claude artifact links stopped working**

*Applies to Claude Team and Enterprise plans.*

**Symptom.** Users can't open, edit, download or share artifacts in Claude, even ones they created themselves. Public links fail, and so do links held by people who were invited by email.

**Likely cause.** The Artifacts setting in Organization settings > Artifacts was turned off. That switch blocks everyone in the organization, creators included, and it disables links that were already shared. No artifact is deleted, but nobody can open one to restart it.

**How to confirm.** Test an item that the switch leaves alone. Legacy artifacts and live artifacts keep working while Artifacts is off, and so do links already shared to them or to chat or Cowork files. One case breaks the pattern: if someone republished one of those items as an artifact and shared that link, the link stops working too.

**Fix.** Make sure "Cloud code execution and file creation" is on in Organization settings > Capabilities, since it has to be on first. Then open Organization settings > Artifacts and turn on Artifacts. Users can again create artifacts, publish them to a shareable Anthropic-hosted page, and share them inside the organization.

**If only outside access fails.** Sharing beyond the organization depends on two other settings, External sharing (anyone with the link) and Email invitations outside your organization (specific people invited by email). Turning on one doesn't turn on the other, so check the setting that matches the kind of link that is failing.